`client.beta.deployments.pause` and `client.beta.deployments.unpause` pause and unpause a beta Managed Agents deployment in the Anthropic TypeScript SDK. Each takes `deploymentID`, the deployment's identifier, as its first argument. The `pause` method calls `POST /v1/deployments/{deployment_id}/pause`, and the `unpause` method calls `POST /v1/deployments/{deployment_id}/unpause`. Both return the deployment as `BetaManagedAgentsDeployment`.

```
client.beta.deployments.pause(deploymentID, { ...params }) -> BetaManagedAgentsDeployment
client.beta.deployments.unpause(deploymentID, { ...params }) -> BetaManagedAgentsDeployment
```